Shift supervisors at a distribution warehouse type questions into a C# dashboard, and Claude checks bin counts through the company's own lookup function. The supervisors want each step visible as it is produced, grouped by request.

The Claude C# SDK's tool runner, currently in beta, runs such functions automatically when Claude calls them. It is created with `client.Beta.Messages.ToolRunner`, which takes a `MessageCreateParams` and a collection of tools. Calling `runner.Streaming()` returns a nested async sequence containing one inner stream for each API call, so the grouping comes for free from two `await foreach` loops.

```csharp
var client = new AnthropicClient();
// binCountTool is defined with the SDK's tool helpers
var runner = client.Beta.Messages.ToolRunner(
    new MessageCreateParams
    {
        Model = Model.ClaudeOpus5_6,
        MaxTokens = 1024,
        Messages = [new BetaUserMessageParam { Content = "How many units are in bin A12?" }],
    },
    [binCountTool]
);

await foreach (var stream in runner.Streaming())
{
    await foreach (var streamEvent in stream)
    {
        // handle one event from this API call
    }
}
```